**Q: What's the Engineering plugin in Claude Cowork actually for? Do I need a bunch of tools hooked up before it does anything?**

The Engineering plugin for Claude Cowork streamlines common engineering workflows: standups, code review, architecture decisions, incident response and technical documentation. Integrations aren't a prerequisite, because the plugin works either with your existing tools or standalone. It ships with skills that you run as slash commands, such as `/standup` for a standup update and `/incident-response` for handling an incident. If you do want Cowork to work directly with systems like PagerDuty or Slack, you set those up separately under Customize → Connectors.